**Q: What do I actually get back from the ip-legal infringement-triage skill, and where does it end up?**

You get a triage memo built around a flag list with direction. The factors are sorted into what cuts toward the senior party, what cuts toward the accused party and what is mixed. The skill, from Anthropic's claude-for-legal repository, tells Claude never to conclude, and it states the rule for doubtful points this way: "If uncertain, flag — the attorney decides."

As for location, Claude is told to write the memo to the matter folder or to the practice outputs folder. A work-product header is applied according to the user's role, which comes from the plugin's practice profile.